**Annotated trace: two calls by a search-only agent in Claude Managed Agents**

This agent is meant to look through a repository and nothing more. Its prebuilt toolset, `agent_toolset_20260401`, is switched off by default, and two tools are switched on by name:

```json
{
  "tools": [
    {
      "type": "agent_toolset_20260401",
      "default_config": { "enabled": false, "permission_policy": { "type": "auto" } },
      "configs": [
        { "name": "glob", "enabled": true },
        { "name": "grep", "enabled": true }
      ]
    }
  ]
}
```

The excerpts below show only the relevant fields. In each one, the place to start is the top-level `evaluated_permission`, the result of the permission check. It takes the value `"allow"`, `"ask"` or `"deny"` under any policy, on `agent.tool_use`, `agent.mcp_tool_use` and `agent.custom_tool_use` events, although some custom tool events omit it.

**First call: `grep`.**

```json
{
  "type": "agent.tool_use",
  "name": "grep",
  "evaluated_permission": "allow",
  "evaluation": { "type": "auto", "evaluated_permission": { "type": "allow" } }
}
```

The tool is enabled, so the `auto` policy applied: the server found the call safe and it ran. The nested `type` repeats the top-level string, as it always does in the `auto` form. A `reason_code` would appear beside it for an `ask` or a `deny`.

**Second call: `write`.**

```json
{ "type": "agent.tool_use", "name": "write", "evaluated_permission": "deny" }
```

No `evaluation` object appears. The agent named a tool that is not enabled in the session, and the server refused without evaluating any policy. The object is missing in one other case as well: events recorded before the field existed.